**An installed Claude Code plugin stopped loading with a marketplace error**

A user may open `/plugin` and find `Marketplace "<name>" is blocked by enterprise policy` or `Marketplace "<name>" is not in the allowed marketplace list` for a plugin already on the machine. This happens because Claude Code re-examines installed marketplace plugins as each session begins. The same check runs ahead of any download: adding a marketplace, installing, updating, refreshing, and auto-updating all pass through it. The rules behind these messages are the managed settings `blockedMarketplaces` and `strictKnownMarketplaces`.